**A new turn that returns before the agent answers**

A loop that reads history along with the stream can find a previous turn's idle event and conclude that the message just sent is finished. A Python client for Claude Managed Agents with async tools prevents this with one step ahead of sending the `user.message`: it fetches the idle events that exist so far and marks their IDs as handled in its `seen` set. The filter that selects them is `types=["session.status_idle"]` on `client.beta.sessions.events.list`.

```python
earlier = client.beta.sessions.events.list(session.id, types=["session.status_idle"])
seen.update(event.id for event in earlier)
```